Six kinds of comparison are available when writing a condition in a rule for the hookify plugin. A check that some text is absent uses `not_contains`, and a check that it is present uses `contains`. An exact string match calls for `equals`. Tests on the beginning or end of a string use `starts_with` and `ends_with`. The most common choice, according to the hookify README, is matching a regular expression with `regex_match`. The chosen name goes in the condition's `operator` key:

```yaml
conditions:
  - field: transcript
    operator: not_contains
    pattern: npm test|pytest|cargo test
```